Why would a failed file upload from Ruby not be attempted again, when the Anthropic Ruby SDK retries certain errors by default? Check what kind of value was uploaded. For one accepted input, the SDK can't tell a file from a pipe, and because pipes cannot be rewound, it switches retries off. The upload still works, only without retries. That input is a raw `IO` descriptor.